`/firecrawl:scrape` and `/firecrawl:crawl` are two slash commands in the Firecrawl plugin for Claude Code, and they differ in scope. The first extracts a single webpage as clean markdown. The second crawls an entire website and extracts content from it.

```
/firecrawl:scrape
/firecrawl:crawl
```